**A teammate told me the Go client for Claude can only pick up a federated identity from a file on disk. True?**

That's mistaken. The Anthropic Go SDK (`github.com/anthropics/anthropic-sdk-go/v2`, plus its `option` package) also accepts a Workload Identity Federation token provider: a `func(ctx context.Context) (string, error)` that returns the identity token, such as a SPIFFE JWT-SVID. Pass it with four IDs:

```go
// fetchJWTSVID is your func(ctx context.Context) (string, error)
client := anthropic.NewClient(
	option.WithFederationTokenProvider(fetchJWTSVID, option.FederationOptions{
		FederationRuleID: os.Getenv("ANTHROPIC_FEDERATION_RULE_ID"),
		OrganizationID:   os.Getenv("ANTHROPIC_ORGANIZATION_ID"),
		ServiceAccountID: os.Getenv("ANTHROPIC_SERVICE_ACCOUNT_ID"),
		WorkspaceID:      os.Getenv("ANTHROPIC_WORKSPACE_ID"),
	}),
)

message, err := client.Messages.New(ctx, anthropic.MessageNewParams{
	Model:     anthropic.ModelClaudeOpus5_6,
	MaxTokens: 1024,
	Messages: []anthropic.MessageParam{
		anthropic.NewUserMessage(anthropic.NewTextBlock("Summarize today's deploys")),
	},
})
```

The SDK invokes your provider ahead of every token exchange, so the SVID it presents is unexpired. Requests through `client.Messages.New`, here to Claude Opus 5.6, are written the usual way.